At 2 a.m., an on-call engineer notices that a newly launched AI agent is producing odd results. Her instructions say to revert "if quality drops," and she cannot tell whether this counts. Everyone who could decide is asleep.

Anthropic's forward deployed engineering (FDE) team recommends preventing this situation before go-live. Teams should define a rollback trigger, the condition for pulling the agent back, that is specific enough for whoever is on call to act on without a meeting. A vague phrase like the one in her instructions fails that test.

The FDE team also recommends planning the cutover, the switch from the current process to the agent, before go-live. That plan should include cases already in flight, meaning work that has started but is not finished when the switch happens. Both recommendations belong to step 12 (Plan the rollout) of the team's playbook.